A Claude Tag bundle's method and path limits check only what a request shows. A Google Cloud batch or copy request sent through Claude Code's self-hosted Agent Proxy can therefore act on other objects that the proxy's Google Cloud identity can reach. To refuse batch requests, turn on at least one type of block by listing it in the proxy's `SELF_HOSTED_AGENT_PROXY_BLOCK_DANGEROUS_CLOUD_CALLS` environment variable. The `storage` type also covers some Cloud Storage copies. These blocks are best effort.